The datapack-builder skill in Anthropic's Investment Banking plugin ends Phase 1 of its workflow with Step 1.5, "Note key context." While preparing a financial data pack, Claude records five things at this step: the transaction structure and rationale, the management team's background, investment highlights from the source materials, risk factors and considerations, and any data gaps or inconsistencies.